"Tool use" is a part of the Claude Academy course "Claude with Amazon Bedrock". After an introductory lesson, it covers tool functions, JSON Schema for tools, handling tool use responses, running tool functions, sending tool results and multi-turn conversations with tools. Further lessons deal with adding multiple tools, batch tool use, structured data with tools, flexible tool extraction and the text editor tool. A quiz on tool use ends the part.